The `content` field of a memory in a Claude API memory store (beta) holds UTF-8 text and has a maximum size of 100 kB, which is 102,400 bytes. The limit is stated for the `content` body parameter of the Create a Memory endpoint and for the `content` field of the returned memory object. It is a count of bytes, and the memory's `content_size_bytes` field reports the size in UTF-8 bytes.